Some items in Claude's first draft of a five-item benchmark for your work may be irrelevant, some may be too easy, and some may have passing criteria that are wrong. Read the draft as you would a colleague's proposal, point out each of these problems to Claude, and look at how it revises the items. Claude Academy's beta course "AI Fluency for Scientists" makes this review the second step, giving Claude feedback on the personal benchmark.